Dental-practice software is gaining a feature that tidies clinicians' visit notes with Claude, and those notes contain protected health information (PHI). The developer spots an existing workspace where Anthropic doesn't retain prompts or responses and assumes it is the safest destination for the notes.

The assumption is wrong. That workspace uses Enterprise Frontier Safeguards (EFS), a beta offering that gives eligible organizations Zero Data Retention (ZDR) with customer-owned storage. EFS is not a HIPAA-eligible service, and it is not covered under the customer's Business Associate Agreement (BAA). Having a BAA with Anthropic therefore doesn't extend to that workspace, and ZDR doesn't change the rule. Do not send PHI to a workspace that uses EFS. The developer keeps the visit-note requests away from every EFS workspace and plans a separate place to run that workload.